**Q: We support both Amazon Bedrock and Claude Models on Google Cloud (Google managed). Do I need separate mental models for Resumable Messages limits?**

Mostly one will do. On both platforms Resumable Messages is in beta, message threads are unavailable with or without it, and batch requests neither receive nor send resumption tokens. That means batch inference jobs on Bedrock and batch prediction jobs on Google Cloud. Token scope differs: where a token is normally tied to an organization and workspace, Bedrock uses the AWS account and Google managed uses the Google Cloud project. Each side also has its own extras. Bedrock support excludes AWS GovCloud, and `bedrock-runtime` requires InvokeModel, not Converse. Google managed adds rules about field order or a constant `max_tokens` when you use prompt caching.